**Calling a plugin skill from a slash command**

A Claude Code plugin slash command can call on a plugin skill by naming it in the prompt and listing what the skill should ensure. One such list asks that API documentation follow the OpenAPI 3.0 specification, use the plugin's documentation style, document all endpoints and schemas, give realistic usage examples and cover all error scenarios. The line that introduces those requirements reads:

```markdown
Use the api-documentation-standards skill to ensure:
```

It comes from `document-api.md`, an example command that the plugin-dev plugin's command-development skill provides in anthropics/claude-plugins-official.